To get going quickly, Hal pasted a pod's IP address into his runners' configuration. The pod was replaced overnight, and the address he pasted no longer leads anywhere.

The Claude Code self-hosted Agent Proxy, which runners register through by default once they have its address, needs a fixed address. Put a Kubernetes Service or an internal load balancer in front of its pod, so that the address runners use stays the same when the pod is replaced. The pod gets no public address. For a single replica with runners in the same cluster, the example Service is:

```yaml
apiVersion: v1
kind: Service
metadata:
  name: agent-proxy
  namespace: agent-proxy
spec:
  type: ClusterIP
  publishNotReadyAddresses: true
  selector:
    app: agent-proxy
  ports:
    - port: 8443
```

Runners outside the cluster need an internal load balancer in place of this `ClusterIP` Service. Hal keeps the Service once it exists, because a new Service can get a new address.